**Q: I typed "reviewer feedback needs addressing" in Claude Code's agent view and it launched my custom `reviewer` subagent. What happened, and how do I control this?**

Agent view (`claude agents`, research preview) checks the first word of your prompt. If it matches a custom subagent's name, that subagent runs as the new session's main agent, even when you meant the word as plain text. Start the prompt with a different word to avoid the match.

When you do want the subagent, be explicit by mentioning `@reviewer`; an `@<agent-name>` mention works anywhere in the prompt. The same symbol targets repositories: `@<repo>` runs the session in that repository. If one `@name` matches both a subagent and a sibling repository, the subagent takes precedence.